**Start from the problem, then pick the context feature**

Before enabling another context-management feature in an agent built on the Claude API, a builder should name the problem it would fix. Tool outputs piling up points to tool-result clearing, which removes old, re-fetchable results. A conversation growing too long points to compaction, which replaces earlier turns with a summary. Progress that must survive across sessions points to the memory tool, which writes to persistent storage. All three can run together and cover more ground that way, but every added layer brings extra settings to tune and extra interactions to trace, so each should answer a problem the workload really shows.